Match the credential to what your model gateway accepts from a self-hosted Claude Managed Agents server. Microsoft Entra ID tokens issued to the server's own Azure identity correspond to `azure`. Short-lived tokens correspond to `oauth_exchange`, and a single long-lived key corresponds to `env`. Whichever word fits goes in `inference.credentials.supplier` (`CMA_INFERENCE__CREDENTIALS__SUPPLIER`). The server picks none for you, so the setting must be present whenever the inference provider is `gateway`.